To save time last year, the developer of a Claude-based board-game rules explainer stored the app's own replies as the answer key for its tests. Now a different model is up for comparison against the one that wrote that key.

Scoring by closeness to the key is reference-match scoring, and with gold outputs (expected answers) from a model under comparison it rewards imitating that model. The developer should say so plainly to whoever reads the eval's numbers, then change the approach in one of three ways:

- Use a rubric, which grades each output against written criteria.
- Use a pairwise judge, which compares two outputs with each other.
- Have a human verify a sample of the gold outputs before relying on them.

Any judge call must use the same provider's client class and model-ID format as the app itself.